A platform engineer maintains build tooling that many application teams depend on. After each change she faces piles of logs and cannot easily tell which problems are isolated and which are showing up everywhere.

Netflix's platform team built an analysis agent for a similar problem, as described in Anthropic's May 19, 2026 announcement. The agent processes logs from hundreds of builds across different sources. Because changes affect thousands of applications, what matters is finding the issues that recur across many of them. The team relies on multiagent orchestration in Claude Managed Agents, the feature that lets a lead agent break a job into pieces and delegate them to specialists. Multiagent orchestration lets the Netflix agent analyze batches in parallel and surface only the patterns worth acting on.